Marcus manages Macs, Windows laptops, and a few Linux workstations for a research office, and he wants one script to generate Claude Desktop settings for all three. He is unsure whether a yes/no setting should be quoted.

When connecting Claude Desktop to Claude for Government, the answer depends on the platform. The macOS and Windows profiles take every value as a string, including `true`. The Linux managed settings file uses native JSON types, so the same value is an unquoted boolean there. His script should produce these forms for `disableDeploymentModeChooser`, the key that hides the claude.ai sign-in option.

macOS profile:

```xml
<key>disableDeploymentModeChooser</key>
<string>true</string>
```

Windows `.reg` file:

```text
"disableDeploymentModeChooser"="true"
```

Linux, in `/etc/claude-desktop/managed-settings.json`:

```json
"disableDeploymentModeChooser": true
```